A static-site generator uses Claude with file-writing tools. Two things worry its maintainer: some turns get cut off partway because the output limit is too low, and nothing stops a confused run from cycling through tool calls for far too long.

The Claude SDK tool runner (beta), which automates the loop of calling the API, executing tools and returning results, has controls for both. It supports per-turn retries and parameter changes, so when a turn is truncated the maintainer can raise `max_tokens` and re-run that turn. Separately, `max_iterations` bounds the whole loop. Both are available without hand-writing the loop. One caveat applies in Ruby: when code takes over a turn with `runner.feed_messages(...)` and supplies the assistant message and tool results itself, `max_iterations` doesn't count those turns, so the code has to count them.